**Q: Claude Code fails some streamed responses because an event name arrives damaged. I'd like to just switch that check off. Any downside?**

There is a real one: with the check off, a tool call can run on incomplete input.

The check fails a streamed response when a stream event's name is damaged or missing. The environment variable that turns it off is `CLAUDE_CODE_DISABLE_STREAM_DAMAGE_CHECK`, set to `1`, and it requires Claude Code v2.1.337 or later:

```bash
export CLAUDE_CODE_DISABLE_STREAM_DAMAGE_CHECK=1
claude
```

Setting it in your shell this way limits the change to that terminal session.